Amazon Bedrock sometimes lists a model under a different ID from the one a self-hosted Claude Managed Agents server looks for. With `inference.provider` set to `bedrock`, the server then doesn't find it, and an agent save returns `model is not supported`. Mapping the model ID is the remedy. One example of the mismatch is a model for which none of the inference profile IDs begin with the configured `model_id_prefix`.